A recipe and meal-planning app routes easy turns to an older, cheaper model and harder ones to Claude Fable 5.1. To confirm that routing never damages earlier reasoning, the team wrote an audit that looks only at the request where the model changes. It comes back free of history problems, while later turns still lose reasoning.

The audit is too narrow for preserved thinking on the Claude API. A prefix break happens when content before a replayed `thinking` block has changed. On a downgrade to a model that cannot read Claude Fable 5.1's blocks, the model check drops them first and reports only `model_binding_mismatch`, hiding any edit for that request. The break appears on the next Claude Fable 5.1 turn, as a 400 with `prefix_mismatch_behavior` at `"error"` or as `prefix_binding_mismatch` at `"drop_block"`.

The audit must scan and measure every turn of a mixed-model conversation, including those after the switch.